"Make the optimizer predict before it measures" sets the required contents of each round's proposal in a Claude cost-reduction search. Every cell, meaning each configuration to be run, gets a point estimate and an 80% interval, on score and on cost alike. The proposal also lists named falsifiers, statements of the form "if X happens, the lever is dead; say so".